No error appears in the logs of a beekeeping journal app, yet its Claude agent opens every session by reporting that it has no hive history. Observations that it is told to save are gone the next day. The sessions do have a memory store attached, which is a set of files that Anthropic stores and copies into the sandbox.

The cause is the worker. The app runs Claude Managed Agents in a self-hosted environment, served by the `ant` CLI:

```sh
ant beta:worker poll --environment-id env_... --workdir /workspace
```

The CLI worker does not mount memory stores. A session that attaches one still runs, which is why nothing fails visibly. The agent finds nothing at `/mnt/memory/<store-name>/`, and no changes sync back. The fix is to serve these sessions with the SDK's `EnvironmentWorker`, or to keep `ant beta:worker poll --on-work` on the host and run `EnvironmentWorker.handle_item()` inside each per-session sandbox.